Usage of Claude Haiku 5.5 has started to appear on the bill of an event-planning startup, and its developer is puzzled because none of the agents that he configured use that model. The change began the week a colleague switched on daily session reviews.

The reviews explain the charge. Risk detection in self-hosted Claude Managed Agents has Claude examine agent sessions for risky behavior, and each review is a call to Claude Haiku 5.5 made through the organization's inference provider. For that reason, checks are billed to the organization. A check sends each new or changed session, along with the agent's setup, for review. Checks run daily, and clicking **Run check** in the console on the server starts one immediately. The risk detection pricing details cover what the reviews cost.